**My logger never sees the fallback request**

*I have a logging middleware and the Anthropic SDK's refusal-fallback middleware on one client. When Claude declines a `client.beta.messages` call, the resend to the fallback model doesn't show up as its own log entry. Bug?*

Check the registration order. When the refusal-fallback middleware reacts to `stop_reason: "refusal"`, the second request it sends goes through only the middleware registered after it. Anything registered ahead of it isn't run for that second request.

So a logger registered first wraps the refusal-fallback middleware and misses the request to the fallback model. Move the logger to a position after the refusal-fallback middleware, and both the original request and the resent one pass through it. Apply the same placement to timing or request-annotation middleware that should handle the fallback request.